**Q: Why would Claude Code reject a plugin marketplace called `constructor`? It's nothing but ordinary letters.**

The characters are fine, but the word is reserved. Claude Code reserves the member names that every JavaScript object has, such as `constructor`, `toString` and `valueOf`. When the `name` in `marketplace.json` is one of them, Claude Code refuses the add, registers nothing, and starts its message with:

```text
Cannot add marketplace "constructor": Claude Code reserves this name and cannot register a marketplace under it.
```

If you own the marketplace, change `name` in `marketplace.json` and add it again. If someone else hosts it, ask the owner to change the name, then add it again. Before v2.1.296, adding such a marketplace failed with an internal error in place of this message.